**`tool_use_id` and `result` in a tool confirmation**

`tool_use_id` and `result` are the two values a client fills in on a `user.tool_confirmation` event in Claude Managed Agents (beta). The first is the `id` of the paused tool-use event, the one showing `"evaluated_permission": "ask"`. The second is `allow` or `deny`. A person or the developer's own rule should decide, and an unattended run should get `deny`.

```bash
curl -X POST https://api.anthropic.com/v1/sessions/$SESSION_ID/events \
  -H "Content-Type: application/json" \
  -H "x-api-key: $ANTHROPIC_API_KEY" \
  -H "anthropic-version: 2026-10-21" \
  -H "anthropic-beta: managed-agents-2026-04-01" \
  -d '{
    "events": [
      { "type": "user.tool_confirmation", "tool_use_id": "sevt_abc123", "result": "deny" }
    ]
  }'
```